A contractor named Tomás ran an automated review on a client's pull request and waited for feedback to show up on GitHub. Nothing was posted, and he can't tell whether something broke.

The Code Review Plugin from Anthropic's claude-plugins-official repository stays silent by design in several cases. When its `/code-review` command runs and no comment appears, the README lists five things to check:

- The pull request is closed.
- It is a draft.
- It is trivial or automated.
- It already has a review.
- No issue scored 80 or higher.

In the first four cases the review is skipped. In the fifth, no finding reached 80 on the plugin's 0-100 confidence scale, so no comment is needed. The command also prints to the terminal by default and posts to the pull request only with the `--comment` flag.